# How to confine Claude Tag to chosen Slack channels

Use this procedure when Claude Tag, the Claude app for Slack, should respond only where you choose, as in a one-channel pilot. Most of these controls need the Owner role in your Claude organization; on the Enterprise plan, an Owner can delegate many through the **Claude Tag Admin** permission.

**Check first.** Open **Claude's access > Channels > Slack** and look at the **General** tab. The procedure depends on per-scope switches, meaning separate switches for the organization, each workspace, and each channel. If the tab shows **Respond in channels** instead of **Respond in all channels**, you don't have them and can't limit Claude this way. Blocked channel patterns, which bar Claude from channels by name, are the alternative.

1. Turn off **Respond in all channels** at the top of that **General** tab.
2. Open every workspace or channel page that has its own setting, shown by **Set for this workspace** or **Set for this channel** under the switch. Click **Use inherited setting** beside that line so the scope follows the **Slack** page. This step matters because a channel's own setting beats the off setting above it.
3. Find each chosen channel with the search field on the **Channels** tab, open its page, and turn on **Enable Claude Tag in this channel** at the top of its **General** tab.

These switches don't settle one-to-one DMs, channels with guests, or shared channels, which need separate handling.

**Afterward.** Two further controls narrow the allowed channels. The restriction toggle under **Access** on the **Slack** page's **Advanced** tab decides who can use Claude. It reads **Restrict to roles with Claude Tag access** on Enterprise and **Restrict to your organization** on Team, and only an Owner can change it. A per-channel spend limit caps what a channel spends.